A high school chemistry teacher made a molar mass calculator with Claude and wants it as a desktop program. It only needs to take numbers and show results. Before installing, he asks what it could do on his laptop if he grants it nothing extra.

Claude's "Install as app" feature, which turns a Claude artifact into a Mac or Windows app and launched in beta on November 24, 2026, has three levels of permissions: Default, App permissions, and Full computer access. At the Default level, an installed app can only do what it would be able to do in a browser. That is the answer for the calculator: it has its own icon and window, and its reach stays that of a webpage.

The other two levels are ones an app can ask for. App permissions covers features such as notifications, and Full computer access covers running programs and handling files.